`headersHelper` is a command that a Claude Code plugin marketplace setup (v2.1.238 or later) can name so that Claude Code runs it and sends the JSON object it prints as HTTP headers for archive downloads. The command has to succeed for the request to go out. If it exits non-zero, runs past 10 seconds, or prints anything other than a JSON object of string values, Claude Code doesn't perform the fetch or download that the command was run for. Valid output looks like this:

```json
{"Authorization": "Bearer eyJhbGciOiJSUzI1NiJ9"}
```